**How synced plugin marketplaces work in a Claude organization**

A Claude Team or Enterprise organization gets plugins for claude.ai and Cowork from marketplaces, which are sources such as a GitHub or GitLab repository the organization syncs or one of Anthropic's catalogs. All of them are listed under **Marketplaces** in **Organization settings**, which is a tab of **Plugins & skills** in one layout and its own page in another. Each row shows the marketplace's sync status and how many items it holds. Selecting a row opens the marketplace's page, where the controls decide two things: when it syncs, and what availability its plugins start with.

*When it syncs.* Nothing syncs on a schedule. There are exactly two triggers. The first is manual: someone selects **Re-sync**, a button that reads **Check for updates** in some cases and that is also offered in the marketplace's row menu. The second is **Sync automatically**, found in the **Sync** section, which starts a sync when someone pushes to the repository's default branch. That setting requires a webhook on the repository.

*What availability plugins start with.* Availability decides whether a plugin is hidden from members, offered to them, installed for them, or always on. A marketplace's **Default access** supplies that value for every plugin from the marketplace that has no setting of its own, and it also covers plugins added to the marketplace later. An organization that sets its internal marketplace to **Available to install** therefore has each new plugin listed for members once it syncs, unless that plugin has its own setting. Anthropic's directory offers a shorter list of choices: **Not available** and **Available to install** only.